**Q: Our team lead wants to avoid community wrappers. If we call Claude from C#, do we get an Anthropic-maintained library, and can it run tools for us?**

Yes on both counts. The C# SDK for the Claude API is the official Anthropic SDK for C#, so a third-party wrapper isn't needed. Tool use, where Claude asks your application to run a tool and you send back the result, is supported through the Messages API. If you would rather not drive that back-and-forth yourself, the SDK offers `BetaToolRunner`, a helper that runs the tool execution loop automatically. Tell your lead that `BetaToolRunner` is in beta.